# Troubleshooting the Zoom Meeting SDK on macOS: The Four Issue Categories

The Zoom plugin is a Claude plugin for planning, building and debugging Zoom integrations. It lives under `partner-built/zoom-plugin` in the `anthropics/knowledge-work-plugins` GitHub repository. One of its reference files, `skills/meeting-sdk/macos/troubleshooting/common-issues.md`, is titled "macOS Common Issues" and covers problems with the Zoom Meeting SDK (software development kit) on macOS.

The guide sorts those problems into four categories: join/start flow errors, delegate callback gaps, custom UI regressions and version drift. This passage looks closely at the first two.

**Join/start flow errors** are failures in joining or starting a meeting. The guide asks the developer to validate two properties of the signature, its freshness and its role. It also asks for confirmation that the meeting identifier and passcode mapping are right. One further check is tied to the start path: the host token, called the `ZAK`, should be validated.

**Delegate callback gaps** are cases where expected callbacks to a delegate are missing. The guide's advice has one part about order and one part about object lifetime. Delegates and controllers must be registered before the feature is used. Coordinator and service objects must stay strongly referenced through the session lifecycle.

The two categories send a developer to different places. Join and start failures lead to the values supplied to the flow: signature, meeting identifier, passcode and `ZAK`. Callback gaps lead to the app's own code, specifically when registration happens and how long objects are held.